The churn-signals.md reference in the review-reputation skill of Anthropic's Small Business plugin defines two thresholds for any customer with three or more orders or jobs:

```
their normal interval = median gap between their own orders
quiet                 = current gap > 2× their normal interval
gone                  = current gap > 3× their normal interval
```

The baseline is the customer's own median gap. In the file's example table, M. Alvarez has a normal interval of 6 weeks and a current gap of 5 months, and is read as "Gone — win-back."